**Grounding that changes agent performance**

Live project data, team history, and structured workflows are the three kinds of grounding that, in one team's experience, bring AI agents to a different level of performance. That team also warns that the backend must hold up once agents operate at enterprise scale. Both points make up the lesson "Capability needs infrastructure to match," which monday.com's team took from rebuilding its platform around humans and agents.